**Build or buy for agent memory: where does Twilio's Michael Carpenter land?**

He doesn't accept the standard "build versus buy" framing. Carpenter, who built the Feature Factory development system with Claude Code, prefers to build core pieces or an MVP and then integrate. He built local memory and dreaming systems himself because, as he put it, the patterns are really just API calls, and integrating anything deeply into a workflow means understanding the abstraction first. He added that the problem changed with scale. In his view, memory for a single developer is a file-system problem, while multi-tenant agent memory with audit trails is an infrastructure problem, and the two have different "right answers."